**Q: I'm in a company's legal department and most of our cases are run by outside firms. What will my practice profile contain after the litigation-legal setup interview?**

You would select the `in-house` role, and the cold-start-interview skill of the litigation-legal plugin (anthropics/claude-for-legal) writes the full in-house structure for it. That means four parts: a Company profile; a Risk calibration section with rows for ASC 450 (the accounting standard), reserves and board memos; an Outside counsel bench; and a Board/audit committee memo section. Sections meant only for solo practitioners, namely fee structure, retainer and contingency, are either left out or marked N/A. The profile is the `CLAUDE.md` configuration file that every matter intake reads from.